**In my GitHub Actions pipeline, should I publish to the MCP Registry first and npm afterwards, or the reverse?**

The example workflow for an npm-based MCP server goes npm first. It checks out the code, sets up Node.js, installs, tests, builds and publishes the package:

```yaml
- uses: actions/checkout@v5
- uses: actions/setup-node@v5
  with:
    node-version: "lts/*"
- run: npm ci
- run: npm run test --if-present
- run: npm run build --if-present
- run: npm publish
  env:
    NODE_AUTH_TOKEN: ${{ secrets.NPM_TOKEN }}
```

Once those steps are done, the job turns to the MCP Registry (currently in preview): it downloads the `mcp-publisher` command-line tool, verifies it with cosign, authenticates, and runs `./mcp-publisher publish`.